**Turns with no agent ID**

A data engineer named Tobias loads traces from Managed Agents sessions into a warehouse table keyed on the agent's ID. Some rows are rejected because that column is empty, and those same rows have no prompt or input text.

These rows are advisor turns. The Claude API emits an OpenTelemetry `anthropic.session.turn` span for each turn, the work done on a session thread for one trigger, and the span looks different on an advisor thread. There, `gen_ai.agent.name` is `anthropic.advisor` and `gen_ai.request.model` holds the advisor's model. Four attributes are absent:

* `gen_ai.agent.id`
* `gen_ai.agent.description`
* `gen_ai.system_instructions`
* `gen_ai.input.messages`

Tobias can make those four columns nullable and pick out advisor rows by checking whether `gen_ai.agent.name` equals `anthropic.advisor`.